Providers can be found through the NPI MCP connector from a name, a location, a specialty or an organization, and wildcards are supported. Results can be filtered to individuals, labelled NPI-1, or to organizations, labelled NPI-2. The tool reference of the Prior Authorization Review Skill in Anthropic's anthropics/healthcare repository calls this search tool `npi_search_providers`.